To give Claude one more route on a ticketing API, Marcus, an admin at an events company, has removed the existing link and now needs to restore it without loosening the restrictions it had.

He reconnects the Claude Tag authorization server with the same **Token endpoint**. In **Issuer URL** he enters the audience copied from the old row of the **Authorization servers** table, or leaves the field empty if the row showed none. He enters the other collected values, including the new path under **Allowed API paths**, and picks the original bundle if the list offers it, which keeps the `profile_id` the same.

Once he clicks **Connect server**, Claude can use the connection in that bundle's places with no **Methods** or **Path prefixes** limits. He sets them again right away in **Edit connection**, making sure any **Path prefixes** also cover each path he added.